**There's an `svac_...` service account in my Claude usage report that nobody on my team created, and I can't find it in our service account list. What is it?**

It can be an Anthropic-managed service account. The Usage and Cost Analytics API (beta) attributes token usage from some Claude Managed Agents sessions to such an account, whose ID starts with `svac_`. It appears in the `actor` dimension, which records who usage is attributed to.

Two details fit this case. The account doesn't appear alongside the service accounts that you create, which explains why your search found nothing. And `api_key_id` is `null` for this usage. The attribution applies to some Managed Agents sessions, not all of them.